Last month a refactor silently changed the reply length limit in a plant-care reminder app, and no test caught it. The Rust tests looked only at what came back from Claude and never at what went out.

`MockHttpClient`, the mock client in the Anthropic Rust SDK (beta), covers the outgoing side too, because it records the requests it receives. It is available with the `test-util` Cargo feature. After the code under test makes its call, `api.last_request().json()` gives the JSON of the latest request, which can be indexed by field name. With `params` built using `.max_tokens(1024)`, the check reads:

```rust
let api = MockHttpClient::new();
api.push_message(Message::mock("Water the fern."));
let message = api.client().messages().create(params).await?;

assert_eq!(api.last_request().json()["max_tokens"], 1024);
```

A future refactor that alters `max_tokens` now fails this assertion.